**Q: Suppose I hand out copies of a GPLv3 program, some as gifts and some sold. What does the license's introduction say I owe the people who get them?**

The preamble of the GNU General Public License version 3 names three duties, and they are the same "whether gratis or for a fee." You must pass on to recipients the same freedoms that you received. You must make sure that they receive or can get the source code. You must also show them the license terms so that they know their rights. The preamble presents these as responsibilities to respect the freedom of others. Its text appears in `THIRD_PARTY_NOTICES.md` in Anthropic's anthropics/skills repository, under the entry for FFmpeg 7.0.2.